`org:admin` OAuth credentials for Anthropic's Admin API, the organization-management endpoints under `/v1/organizations/*`, can be obtained along two routes. A person working at a terminal signs in interactively with `ant auth login` in the `ant` CLI and then exports the token, which is short-lived, as `ANTHROPIC_AUTH_TOKEN`. An automated workload such as CI should not log in interactively. It relies on a federation rule with `oauth_scope: org:admin`, and the SDK or CLI exchanges the workload's identity token for access on its behalf.